Adaptive thinking is not reserved for the latest Claude releases. A developer maintaining an application on an older Sonnet can use it too, if the model is Claude Sonnet 4.6. On that previous-generation Sonnet, which has a 1M context window and 128K max output tokens, adaptive thinking is both supported and the option that Anthropic recommends.